On a shared build machine at a recipe-video company, a job that changes teammates' access to Claude projects seems to ignore its new admin token. The machine's shell profile has exported a regular API key for months.

The job manages workspace members through the Admin API using an access token with the `org:admin` scope. That token belongs in the `ANTHROPIC_AUTH_TOKEN` environment variable. When `ANTHROPIC_API_KEY` is set as well, both the Anthropic SDK and the `ant` CLI send the API key, so the token never goes out. If that key is scoped to a single workspace, it doesn't work for Admin API endpoints.

The fix is to clear the key before running the job:

```bash
unset ANTHROPIC_API_KEY
export ANTHROPIC_AUTH_TOKEN="<org:admin access token>"
```

After that, `client = anthropic.Anthropic()` in Python reads the token for calls under `client.organization.workspaces.members`.